**Q: We've got a help article written for developers, and now admins need the same information explained another way. My understanding is that Anthropic's /kb-article skill would call for a new article here. True?**

Yes. A different audience needing the same information explained differently is one of four cases in which the `/kb-article` skill, in Anthropic's customer-support plugin, says to create a new knowledge base article instead of updating an existing one. Another case is a new feature or product area that needs documentation. A new article is also called for when a resolved ticket reveals a gap, meaning no article exists for the topic. The remaining case is an existing article that covers too many topics and should be split.